`https://claude.ai/api/mcp/auth_callback` is the redirect URI that a customer registers when creating an OAuth client for Claude inside a connector developer's product. Customers learn this from a credentials page written by the developer, which must cover both creating the client and registering that URI. The developer also provides a separate page about where customers find their server URL. Claude links to these pages from the form it presents for connectors that use credentials entered at connection time, the `custom_connection` authentication type.